List projects returns claude.ai projects in ascending order of creation date. Its companion in the Compliance API for Claude Enterprise, List project attachments, sorts by `created_at` ascending and breaks ties by `id`. One exception applies to attachments: for a project in the new projects experience, where Claude runs the work in remote sessions, they are ordered by file path instead.